**Q: Zoom Cobrowse: how do I hide a form field from the agent?**

Use the `piiMask` entry of the settings object. In the pattern shown by the Form Completion Assistant use case, from the partner-built Zoom plugin in Anthropic's knowledge-work-plugins repository, `maskType` is set to `"custom_input"` and `maskCssSelectors` holds a string of CSS selectors for the fields to hide:

```javascript
const settings = {
  piiMask: {
    maskType: "custom_input",
    maskCssSelectors: ".pii-mask"
  }
};
```

Fields that match those selectors are hidden from the support agent who is co-browsing the page. The use case's sample loan form puts the class `pii-mask` on inputs such as `ssn` and `dob`, and its quick start passes a settings object with this `piiMask` entry to `ZoomCobrowseSDK.init`. Several selectors can share one string, separated by commas.